**`url_sources.user_input` in the `anthropic_beta_agent` data source**

`tools.agent_toolset_20260401.configs.web_fetch.url_sources.user_input` is a read-only block in `anthropic_beta_agent`, the data source in the Anthropic Terraform provider (public beta) that retrieves a Claude Managed Agents agent. It offers just two options, `all` and `none`, both of type Attributes with no nested fields of their own. Its two siblings under `url_sources`, named `client_tool_results` and `server_tool_results`, carry those options plus `only` and `except`.

```
tools.agent_toolset_20260401.configs.web_fetch.url_sources.user_input
  all   (Attributes)
  none  (Attributes)
```